# Troubleshooting: an approved connector isn't in the Claude Connectors Directory

**Symptom.** You submitted a remote MCP server or MCP App through the developer portal at claude.ai/directory/manage, it was approved, and it still doesn't appear in the Connectors Directory.

**Check 1: nobody has published it yet.** Approval doesn't list a connector by itself. Open the connector's page in the portal and select **Publish**, which is the action that puts an approved connector in the directory.

**Check 2: the Publish button is missing for you.** When the connector's page shows no **Publish** option, hand the step to a colleague. An organization Owner can publish the connector, and so can anyone who holds the **Directory** permission. Ask one of them to do it.

**Check 3: your users connect to different URLs.** Recall what you entered in the portal's Connection step, where the server's `https://` URL goes. If you selected **Users connect to different URLs**, you also picked **Multiple URLs** or **URL pattern**. With either choice, the listing can't be published until it carries the **Verified** label. The default approval from Anthropic's automatic policy scan is as a Community connector, which doesn't meet that condition, so the listing has to become Verified first. If the listing goes to Verified review, expect a reviewer to ask for test access by email, and keep credentials out of the portal.

**If these checks don't explain it.** Escalations about a connector submission go by email to `mcp-review@anthropic.com`. Read the submission's status and any reviewer feedback in the portal before you write, so that your message reflects where the submission stands.